**`ENABLE_TOOLS` (Stage 1 of the guided demo)**

`ENABLE_TOOLS` is the switch turned on at Stage 1 of the guided demo in Anthropic's Agent SDK workshop (`anthropics/agent-sdk-workshop`). It is a boolean in the Python file `config.py`, and it lets the agent look things up while preparing its company briefing. The research tools themselves are defined in `tools.py` with the `@tool` decorator. Stage 1 is the point at which the learner peeks at `tools.py`, while edits stay confined to `config.py`.